# How to Reconfigure a Running Session in the TypeScript Claude Agent SDK

Runtime setters require streaming input, where `prompt` is a stream of `SDKUserMessage` objects. In TypeScript, `setModel()` and `setPermissionMode()` are methods on the object that `query()` returns. (Python offers `set_model()` and `set_permission_mode()` on `ClaudeSDKClient`.)

1. Write an async generator that holds the second message behind a promise.
2. Keep the return value of `query()` in a variable.
3. When the first `result` message arrives, await the setters.
4. Resolve the promise so that the second turn runs on the new model.

```typescript
import { query, type SDKUserMessage } from "@anthropic-ai/claude-agent-sdk";

function userMessage(text: string): SDKUserMessage {
  return { type: "user", message: { role: "user", content: text }, parent_tool_use_id: null };
}

let release!: () => void;
const ready = new Promise<void>((resolve) => { release = resolve; });

async function* prompts(): AsyncGenerator<SDKUserMessage, void> {
  yield userMessage("Reply with exactly: ready");
  await ready;
  yield userMessage("Reply with exactly: done");
}

const session = query({ prompt: prompts(), options: { model: "claude-sonnet-5" } });

let results = 0;
for await (const message of session) {
  if (message.type === "assistant") {
    console.log(message.message.model);
  } else if (message.type === "result") {
    results += 1;
    if (results > 1) break;
    await session.setModel("claude-opus-5");
    await session.setPermissionMode("acceptEdits");
    release();
  }
}
```

On assistant messages, `message.message.model` reports the model that answered. Expect the first `claude-opus-5` request to process the full conversation without cache hits and at the new model's rates, since prompt caches are separate for each model.

TypeScript can apply other settings at runtime too, as in `await session.applyFlagSettings({ effortLevel: "high" })`. This method takes settings file keys, not options fields. Check its reference for the schema and for which keys take effect mid-session.